A travel-planning agent on the Claude API may lose most of its time to sluggish fare and weather lookups. Those lookups are independent and read-only, so beyond running them concurrently the application can begin each one once it has finished streaming, cache repeated lookups and add timeouts. A booking tool has side effects and needs caution, as does any tool with an order, while a near-instant tool isn't worth changing. Should a custom tool run for minutes, the fit is async tools, with safe handling of their output.